# A conversation between two engineers about leaving Claude Opus 4.7

*Priya maintains a Messages API research agent on Claude Opus 4.7. Tomás has already moved a service to Claude Opus 5.6.*

**Priya:** We turn thinking off for quick lookups and force a search call. Does that survive?

**Tomás:** No. Thinking is always on in Claude Opus 5.6, so remove the `disabled` thinking type, and change forced tool use to `auto`. Computer use moves to the toolset, with an updated agent loop. That goes for Claude Opus 5, 4.8, 4.7, 4.6, 4.5, 4.1, and Claude Sonnet 5.

**Priya:** We tidy old turns before resending them.

**Tomás:** Stop editing them, and send every thinking block back. The same models need that, plus Claude Opus 5.5 and Claude Sonnet 5.5. And when a live session changes models, keep sending its full history, whatever model it started on.

**Priya:** Our load balancer spreads sessions over two accounts.

**Tomás:** Keep each conversation in the account where it began, or a linked one. That step covers Claude Opus 5.5 back through 4.1, and Claude Sonnet 5.

**Priya:** What about the advisor tool?

**Tomás:** Choose a supported advisor and expect encrypted advice. That is for Claude Opus 4.8, 4.7, 4.6, and Claude Sonnet 5. Teams on Claude Sonnet 5.5 or 5.6 replace Sonnet models named as advisors or fallbacks.

**Priya:** We also run nightly batches and use compaction.

**Tomás:** Hold each batch request to 128,000 output tokens, which applies from Claude Opus 5.5, 5, 4.8, 4.7, 4.6, and Claude Sonnet 5.5 and 5. With compaction, leave room for long summaries. The fast mode check is for Claude Opus 5.5, 5, and 4.6, so it isn't on your list.